**Q: I bought my Claude subscription on my phone. Does that shut me out of the monthly API credits?**

It doesn't. A Max, Ultra, or Team plan bought through Claude for iOS or Claude for Android qualifies for the included Claude API credits, provided it meets the usual conditions: the plan is active and in good standing, and new subscribers have been on it for 7 days.

The claim itself happens on the web. Open claude.ai in a web browser, go to the billing settings for your plan, and link a Claude Console organization in the **API credits** section. The credits then arrive in that organization.